**An event has `transparency_log_leaf_index`, so it's confirmed as committed to the log, yes? What should I actually alert on?**

The index alone confirms nothing. On a Compliance API Activity Feed event, it only points to a position in the Access Transparency transparency log (beta). Before counting the event as committed, fetch and verify an inclusion proof from `GET /v1/compliance/transparency_log/inclusion?leaf_index={index}`.

A `404` for an index read off a served event is transient: the latest signed checkpoint does not cover that position yet, so retry after a short delay. Escalate when an event has an index and its proof remains unavailable long after a covering checkpoint should have been published.